# Troubleshooting: diffs and branch state in Claude Code 2.1.348

These entries cover behavior that Claude Code 2.1.348 (December 15, 2026) introduced.

**Symptom: a diff view shows no content for a notebook.**
Check whether the repository's own git filters change the file, as `nbstripout` does for notebooks. The release changed diff views to show no content for such files in sandboxed, cloud and Remote Control sessions. An empty view there is expected.

**Symptom: on a self-hosted runner, a diff fails or lists edits that nobody made.**
Check whether the session has workspace trust. In a breaking change, git reads without it started skipping most of a clone's filters, with plain Git LFS as the exception. Failed diffs and false edits are known consequences. If the clone is partial, it may need a full fetch.

**Symptom: in VS Code, a file that Claude changed with a Bash command is missing from Review Session Changes.**
The release added those files to Review Session Changes under two conditions. Claude must have changed them in auto or bypass permissions mode, and the project must be a Git repository. Check both, and check that your version is not older than 2.1.348.

**Symptom: you can't tell whether a session's branch is stale.**
Remote Control and cloud sessions on desktop and web gained two indicators in this release. One shows how far the branch is behind its base, and the other shows when its pull request has new commits to pull.